**Deciding whether bureaus can override a tenant-wide value**

Samir is the tenant admin for a department with six bureaus, each set up as its own organization in Claude for Government. He is about to define connectors for the whole department and wants to settle whether a bureau may replace his value with its own.

The tenant Config page puts that question to him directly. Release 2026.10.14.1 changed the page to make a tenant admin choose whether organizations may set their own value the first time the admin sets **Telemetry endpoint**, **Telemetry headers** or **Connectors**. **Connectors** did not offer this choice before that release.

Samir should agree on the answer with the bureau admins before he first sets **Connectors**, because the page requires a choice at that moment. The same applies when he first fills in either of the two telemetry settings.